**For a first-time onboarding covering every wallet, I assume Claude has to pass all the wallet IDs to the TRES commit call. Right?**

No. The first illustrative example in the `tres-data-collection-commit` skill (TRES Finance plugin, anthropics/claude-plugins-community) covers exactly this case: a user has just uploaded wallets and chooses full data collection for all of them. After the user confirms, Claude triggers the commit, which is the Tres Finance on-chain data collection run, with no wallet IDs at all:

```
triggerCommit(balancesOnly: false)
```

Setting `balancesOnly` to `false` means transactions and balances are both collected. Claude reports that the commit was triggered, shows a commit ID, and closes with a suggestion: "Next step: once collection finishes, run balance validation."